**Will every employee be asked about their job after we update Claude Desktop?**

*I read that the app now asks people what kind of work they do. I assume our next update will show that to the whole company?*

No, only new users see it. Claude Desktop on third-party platforms (3P), version 20.3155.0 or later, asks a new user what kind of work they do before it shows the home screen. A user counts as new when the app's data folder for their account on the device holds nothing from earlier use, so an app update doesn't bring up the question. The app also doesn't ask on a Windows virtual desktop if it recognizes the desktop as one that resets when users sign out. While product analytics are on, they can include the answer.